Pointing Terraform at a connected Slack workspace through the Anthropic provider takes two pieces of information: which workspace it is, and which settings it should store itself. The workspace is named by an identifier beginning with `slws_`, and its own settings go in an attributes object. Omitting a setting from that object is not neutral, because Terraform clears it and the value becomes inherited. These two inputs are the required `id` (String) and `settings` (Attributes) arguments of `anthropic_beta_claude_tag_slack_workspace`.

```terraform
id = "slws_01Hq8TzW5mKc2YbX7vNd4RfJ"
settings = {
  enabled = true
}
```